At a small translation bureau, two people each hold half of what is needed. Ingrid is an Owner on the bureau's Claude Team plan. Sam, who built the glossary-checking service on the Claude API, is the Admin of the Claude Console organization where it runs. Neither can connect the plan's monthly API credits to the service.

Claiming takes two roles, both held by the person who claims. On the Claude plan, that person must be the Primary Owner or an Owner for Team, or the subscriber for Max or Ultra. In the Console organization, the same person must have the Admin or Billing role. So Ingrid needs Admin or Billing in Sam's organization, or Sam needs to be an Owner on the Team plan.

Someone with no Console organization at all can create one at platform.claude.com beforehand, or create it during the claim flow.